**What the Compliance API Leaves Out: Message Content and Deleted Data**

The Compliance API gives an organization access to records of its Claude activity, and some kinds of data fall outside its reach. Knowing these boundaries early determines what an integration has to collect by other means or collect sooner.

The Activity Feed is the Compliance API's log of resource events: who did what and when. It holds no prompt text and no model responses. Workloads in Claude Console, and Claude API workloads that authenticate with an API key, go a step further: they expose no message content through the Compliance API at all, with one exception, which is a flagged message returned by the Safety Cases API.

Session transcripts, which cover sessions on users' machines (local) and in the cloud (remote), do carry prompts, responses, and tool calls. Two things are missing from both families: thinking blocks and tool definitions.

Deletion is final. The Compliance API cannot bring back any of the following:

- content hard-deleted through the Compliance API itself
- chat content that a user deleted in claude.ai
- a deleted remote session
- content that the organization's retention policy removed

Whatever has to be kept must therefore be exported while it still exists.

Scheduled tasks combine a visibility gap with a deletion effect. The Compliance API has no endpoint that lists Cowork scheduled tasks or Claude Code cloud scheduled tasks, and the Activity Feed stays silent when a user creates, edits, or deletes one. When a task is deleted, the sessions started by its runs are deleted along with it.